The `pr_review_crew` recipe in the Claude Cookbooks checks every fix with code. A fix from the patcher stands only when four conditions all hold: its proving test passes, no other test breaks, no protected file changed, and the patch changes something. The proving test is the failing test written earlier to demonstrate the bug. The recipe is built on the Claude Agent SDK.